**Porting a timing string from another scheduler**

Lucia moves her school district's weekday attendance report to a Claude agent. She copies the timing string `0 0 9 ? * MON-FRI` from her old job runner, and a colleague suggests `@daily` as a simpler option.

Neither form works for a Managed Agents deployment. In the Claude API's beta `POST /v1/deployments` request, `schedule.expression` is a 5-field POSIX cron expression: minute, hour, day-of-month, month and day-of-week. Seconds and year fields are not supported. The special characters L, W, # and ? are not supported either, nor are predefined shortcuts such as @daily. Weekdays at 9am are written like this:

```json
"schedule": {
  "type": "cron",
  "expression": "0 9 * * 1-5",
  "timezone": "America/Los_Angeles"
}
```

Day-of-week runs from 0 to 7, where 0 and 7 both mean Sunday. The `timezone`, an IANA identifier, is required alongside the expression.